On a machine that already has some other Claude API credential configured, a command intended for Claude Models on Google Cloud (Anthropic managed) may be sent to the Claude API under that credential. The other possible outcome is an authentication error. Either result can come from a command-line tool version that has no support for the offering and so disregards the `ANTHROPIC_GOOGLE_CLOUD_*` variables. The tool is `ant`, the CLI alternative to an SDK, and the remedy is updating it to the latest version.